An IT administrator added a data room entry to the legal team's settings file and expects Anthropic's corporate-legal plugin to show a check mark for it during setup. The check mark doesn't appear, and she wants to know why.

The plugin's cold-start-interview skill separates two states. A connector listed in `.mcp.json` is *available*. A connector that actually responds is *connected*. The skill says these are different and that "confusing them destroys trust."

For each connector the plugin uses, Claude is told to test the connection where it can, by calling a simple MCP tool such as a list or search, and to report ✓ only on a successful response. It must never report ✓ on configuration alone. When there is no way to probe the connector, Claude reports ⚪ "configured but not verified — open your MCP settings to confirm" with a one-line how-to.